**Tool lists and turn limits for lead and helpers**

`run_agent` runs one agent to completion in the Python Claude Cookbook notebook "Multi-agent teams under latency pressure and budgets" (September 18, 2026), and it is called with different settings per role. The lead receives your task tools, the spawn tool `CREATE_SUBAGENTS` and both messaging tools, and it keeps the default `max_turns` of 40. Helpers receive no spawn tool, run with `max_turns=15`, and set `report_to="lead"` so that their final text reaches the lead automatically.

```python
# lead
tools=[*TASK_TOOLS, CREATE_SUBAGENTS, SEND_MESSAGE, WAIT_FOR_MESSAGE]
# helpers
tools=[*TASK_TOOLS, SEND_MESSAGE, WAIT_FOR_MESSAGE]
```